Wanjiru Mwangi runs infrastructure for a logistics company and wants the data from the company's model inference to land in a bucket that the company owns in its own cloud account. She also wants that arrangement described in Terraform, like the rest of her setup.

The Anthropic Terraform provider covers this with the `anthropic_beta_external_storage` resource. It represents a storage bucket in an organization's own cloud account, and Anthropic writes inference data to that bucket from each workspace the storage is attached to. The provider is in public beta, so breaking changes may require updates to her configuration. `terraform init` installs it from the Terraform Registry for any configuration that uses `source = "anthropics/anthropic"`, the only official source address.

```terraform
resource "anthropic_beta_external_storage" "example_beta_external_storage" {
  provider_config = {
    aws = {
      account_id  = "111122223333"
      bucket_name = "acme-safety-retention"
      region      = "us-east-1"
    }
  }
}
```